To show users only the organization's configured provider at the login screen of Claude Desktop on third-party (3P) deployments, with the Claude.ai sign-in option hidden, an administrator can turn on "Disable Claude.ai sign-in". The key behind that label is `disableDeploymentModeChooser`, a boolean that is false by default and dates from version 1.3834.0. The Admin Console does not have it, and its replacement is the more recent key `deploymentMode`.